Logging out of the add-in erases saved Claude for Outlook conversations and writing style, so Vertex AI users of Claude for M365 should hear this before they are asked to sign out and back in. That fresh sign-in is needed during a secret rotation, since Vertex AI connections are not refreshed by a bootstrap endpoint. Until users have signed in again, both secrets coexist: the endpoint returns the new one while the old one stays enabled. Once the old one is disabled, Google's refusal logs out any remaining holder. The key being rotated is `google_client_secret`.